The Meeting.ai connector, listed in the Claude marketplace for working with meeting notes in Claude, includes seven tools besides its ten meeting tools. They come in three groups by name prefix: two contact tools, three drive tools, and two workspace tools. Their exact names are:

```
contacts_search
contacts_update
drive_rename
drive_search
drive_tag
workspace_list
workspace_set_active
```